Setting up tools for a private markets group, an IT specialist named Owen is handed a list of six vendors: Aiera, LSEG, PitchBook, Chronograph, Egnyte and Box. He needs the address at which Claude reaches each one.

Anthropic's anthropics/financial-services repository, Claude for Financial Services, lists an MCP connector for each. A connector is an MCP server that wires Claude to data such as terminals, research platforms and document stores. The URLs are:

- Aiera: `https://mcp-pub.aiera.com`
- LSEG: `https://api.analytics.lseg.com/lfa/mcp`
- PitchBook: `https://premium.mcp.pitchbook.com/mcp`
- Chronograph: `https://ai.chronograph.pe/mcp`
- Egnyte: `https://mcp-server.egnyte.com/mcp`
- Box: `https://mcp.box.com`

The Aiera and Box URLs have no path after the host name, while the other four end in `/mcp`. These connectors are centralized in the financial-analysis core plugin and shared with the rest. Owen may also need a subscription or API key from each provider.